**Is Syracuse University building anything with Claude for fundraising? I heard deans might get donor data directly.**

Yes. Anthropic's customer case study on Syracuse University describes a project, not yet released when the case study was published, that gives deans access to donor reports in minutes. The reports can be filtered by geography and by giving history. Getting there took about three months of data preparation. The case study presents that preparation as the hard part of Syracuse's AI work, because few people fully understand the data relationships and rules that have built up over decades. It also reports that donor query turnaround fell from two weeks to minutes through Claude-powered search across the university's institutional data.